**How sensitive is a read-only plugins key, really? I was going to hand one to a whole team since it can't modify anything.**

It reveals more than the name suggests. In the Claude Enterprise Plugins API, `read:plugins`, `read:org_audit` and `read:compliance_org_data` can each download the files of plugins in members' personal marketplaces, including files that claude.ai's admin settings do not show.

Reach grows further with a `read:org_audit` or `read:compliance_org_data` key bound to your parent organization. By passing `organization_id`, it can download those files in any organization under the parent that has access to the API. The Compliance API Activity Feed can record these downloads, but a record is not guaranteed, so it can't serve as a complete log. API keys shouldn't be shared or checked into source control.